Register, create, activate: that is the order when you use the Admin API to set up a Google Cloud Storage bucket for a workspace's Sealed Safety Data. Registration and activation are API steps, while creation uses a Terraform file that comes from the Claude Console. The Console route also creates the bucket with Terraform, followed by connecting it in the Console. Either path sets up customer-owned storage for Enterprise Frontier Safeguards (EFS), which is in beta.